`runner.params[:messages]` ends with the current turn's tool results once `runner.next_message` has returned in the beta tool runner of the Claude Ruby SDK. The runner has run the tools and appended their output by that point, and it has no hook that returns the results separately. Edits are therefore made in place on the last element, before the next request sends it to Claude.

```ruby
message = runner.next_message
tool_results_message = runner.params[:messages].last
# modify tool_results_message here, before the next request
```

Adding `cache_control` for prompt caching is one typical modification.